The 30-second skew window is the only tolerance that Workload Identity Federation on Claude Platform allows for a JWT whose `exp` (expiry) claim is already in the past. Beyond that window, the token exchange returns `401 authentication_error`. Two things deserve a check when this happens: whether the identity provider is projecting a fresh token, and whether the Anthropic SDK is rereading the token file.